**Q: I pointed the Claude Desktop import at a folder instead of a zip. Sessions came through, but no memory and no project files. Bug?**

That result is expected. In Claude Desktop on third-party (3P), importing a folder doesn't bring memory or project files, so seeing only sessions afterward is normal.

A zip file exported from Claude Desktop can carry them, with both devices on 4.23118.0 or later. Memory moves unless you paused it on the old device, in which case it's in the file but isn't imported. A project's files move if its folder is directly inside the **Projects** folder of your Claude files folder (by default `~/Claude/Projects`) and holds no more than 10,000 files and folders.